# Lab: from an empty project to a running agent in Python

In this lab you make two calls to Claude Managed Agents (beta) with the Python SDK, which sets the `managed-agents-2026-04-01` header automatically. You need a `client` and an existing environment ID.

**Part 1: define the agent.** CreateAgent always comes first. The fields `model`, `system`, `tools`, `mcp_servers` and `skills` sit at the top level of its body.

```python
client.beta.agents.create(
    name="expense-summarizer",
    model="claude-opus-5-6",
    system="Summarize expense workbooks by category.",
    tools=[{
        "type": "agent_toolset_20260401",
        "default_config": {"permission_policy": {"type": "auto"}},
        "configs": [{"name": "web_fetch", "enabled": False}],
    }],
    skills=[
        {"type": "anthropic", "skill_id": "xlsx"},
        {"type": "custom", "skill_id": "skill_abc123", "version": "1"},
    ],
)
```

Observe two things. The toolset's `default_config` holds the default permission policy, while `configs` switches off single tools by name; adding `{"name": "web_search", "enabled": False}` would remove search as well. Each skill names a `type` and a `skill_id`, and the custom skill's version is a string.

**Part 2: start a session.** CreateSession requires `agent` and `environment_id`. Substitute your own IDs.

```python
client.beta.sessions.create(
    agent="agent_abc123",
    environment_id="env_abc123",
    title="March expenses",
    async_tools={"type": "enabled"},
    metadata={"month": "march"},
    initial_events=[{
        "type": "user.message",
        "content": [{"type": "text", "text": "Summarize the March totals."}],
    }],
)
```

The `initial_events` array seeds the session and starts the agent loop in the same call. It takes at most 50 events, accepts only `user.message` and `user.define_outcome`, and is validated all-or-nothing. The `title` string and `metadata` pairs label the session.

**Check yourself:** the model and system prompt appear only in Part 1, because the session reaches them through its `agent` field.